Quinbook: a ticketing system as tools for Claude

Quinbook is a plugin listed in the Claude marketplace for people who use the quinbook ticketing system. Its listing summarizes the purpose in one sentence: "Talk to your quinbook ticketing system in plain language — bookings, slots, calendar, contacts, coupons and cart/order operations as tools for Claude." A tool, in this setting, is an operation that Claude can call while it works on a user's request, so an instruction written in ordinary language can be carried out against quinbook itself.

In technical terms, the plugin is an MCP server that exposes the quinbook API, the programming interface of the ticketing system. The server's tools fall into two groups, distinguished by whether they only retrieve information or also change it.

The read tools retrieve information. According to the listing, they cover four kinds of records: slots, orders, coupons and contacts.

The write tools make changes, and they cover three areas: the cart, the order lifecycle and contacts. These tools execute immediately when called. The safeguard described in the listing sits in the skills that come bundled with the plugin, which require confirming with the user first.

Contacts are the one item named in both groups, so the plugin can look contacts up and also write to them. Orders appear among the read tools, while changes to an order fall under the write tools for the order lifecycle.